Four values belong in the configuration of any reverse proxy that carries client file uploads to a self-hosted Claude Managed Agents server. For size, the proxy has to take bodies of 500 MB. For duration, it has to let one request run for 50 minutes. Buffering stays off, and the idle timeout is set above 10 minutes. All four apply to a single route, `POST /v1/files`, which is how clients upload through the Files API, a preview feature on self-hosted servers.